Three questions about audit evidence are grouped together in Anthropic's Operations plugin: what does each control need as evidence, where is it kept, and when was it last collected? The `compliance-tracking` skill, found in the anthropics/knowledge-work-plugins repository on GitHub, assigns the answers to the component that it names evidence management.